The project-artifact plugin, which publishes project status pages, requires the `Artifact` tool built into Claude Code. That tool needs a claude.ai login, and sessions running on an API key, Bedrock or Vertex don't have it. The plugin's README in Anthropic's `claude-plugins-official` repository states that Claude Code Artifacts are available in beta on Team and Enterprise plans.